Suppose a Claude Managed Agents (beta) container should run on Anthropic's infrastructure, deny network access by default, and still reach package registries and the agent's configured MCP servers. That policy is a `limited` networking object with both allow flags turned on. It belongs under `config`, not beside `name`, in the TypeScript SDK call that defines a cloud environment:

```ts
const env = await client.beta.environments.create({
  name: "my_env",
  config: {
    type: "cloud",
    networking: { type: "limited", allow_package_managers: true, allow_mcp_servers: true },
  },
});
```

The method is `client.beta.environments.create`.